**When a stream ends, our agent executes whatever tool input it has buffered so far. Can that logic stay as we move to Claude Sonnet 5.6?**

No, add a completeness check first. When you stream strict tool calls or structured outputs from Claude Sonnet 5.6 on the Messages API, a tool call counts as finished only after its `content_block_stop` event arrives. A call without that event is unfinished, so discard it: don't execute it, and don't include it in the history that you send back. Expect that a stream with an unfinished call can close with an `error` event.

Review your connection settings too. Claude Sonnet 5.6 delivers this output in larger pieces, and the gap between events can reach 30 seconds. Raise any short idle timeout so that it doesn't cut off a working stream.